# Two engineers discuss a model router that adds Claude Opus 5.6

Priya maintains a router on the Messages API that picks a model for each turn. Marcus was reviewing her plan to add `claude-opus-5-6` for the hardest turns.

**Marcus:** Responses contain thinking blocks, the model's reasoning. Do we filter them before handing a conversation to another model?

**Priya:** No. We keep sending the full history. If the receiving model can't read a thinking block, the API drops it and doesn't bill us for it.

**Marcus:** Say a chat starts on Claude Haiku 5.5 and escalates. Does Claude Opus 5.6 get that reasoning?

**Priya:** It does. Reasoning carries over to it from Claude Haiku 5.5, Claude Sonnet 5.6 and Claude Opus 5.5, plus earlier models in those three classes.

**Marcus:** And from the Fable and Mythos models?

**Priya:** Only two qualify: Claude Fable 5.2 and Claude Mythos 5.2. Reasoning from other Fable or Mythos versions doesn't come along.

**Marcus:** What about the reverse, when the next turn is easy and we route down?

**Priya:** Nothing that Claude Opus 5.6 reasoned carries over to another model. There's no exception for a rollback, or for a refusal fallback, where a declined request is retried on a different model.

**Marcus:** Then those blocks are useless after the first switch away?

**Priya:** Not if the conversation returns. Once we route back to Claude Opus 5.6, it reads its own blocks again. That only works if they're still in the history we send, which is one more reason the router leaves them in place.